To have a GitHub workflow call Claude through Anthropic directly, without going through Amazon Bedrock, Google Vertex AI or Microsoft Foundry, the step supplies an API key read from a secret. This direct Anthropic API route is the default in Claude Code Action. The documented example reads the key as `${{ secrets.ANTHROPIC_API_KEY }}` and hands it to `anthropics/claude-code-action@v1` through the input named `anthropic_api_key`:

```yaml
- uses: anthropics/claude-code-action@v1
  with:
    anthropic_api_key: ${{ secrets.ANTHROPIC_API_KEY }}
```